Contract-Factory — Sociétés & SIREN, a plugin on the Claude marketplace for looking up French company data from the National Business Register (RNE), is provided by Contract-Factory. The French text of the listing says the data is offered by Contract-Factory and describes that company as a "plateforme française de création et de gestion de sociétés", a French platform for forming and managing companies. The English text calls it "a French company-formation platform".